After sending a clinic manager off to approve paying for the clinic's own Claude usage, a veterinary notes app shows a "waiting for approval" screen. Sometimes the manager returns to the app's tab and nothing has arrived. The developer wants to display the exact reason.

Linked billing, part of Claude Platform OAuth (a beta whose behavior can change), gives no reason here. When no callback reaches your redirect URI, three cases look the same from your side:

- The person closed the approval page.
- The `request_uri` from your pushed authorization request had expired.
- That `request_uri` had already been used.

No connection, the record that ties the customer's Claude organization to your user profile, was made. One remedy covers all three cases: create a new pushed authorization request and send the person to approve again. A neutral message with a "Try again" button suits this app better than a guess.